Slack defaults for Claude Tag are set in claude.ai by an organization owner. Together with the workspace's settings, they are what a Slack channel inherits by default for whether Claude is on and how it behaves. When a channel is supposed to follow those values, leave the setting alone. That guidance matters when changing settings with the Claude Tag API, a beta for Claude Enterprise organizations only.